A platform engineer at a logistics company manages the team's infrastructure as code and wants a list of every Slack channel in one workspace where Claude has been set up, along with how each is configured.

The Anthropic Terraform provider (source address `anthropics/anthropic`, in public beta) has a data source for this: `anthropic_beta_claude_tag_slack_channels`. It lists the Claude Tag channels of one Slack workspace and returns them in a read-only list called `items`.

```hcl
data "anthropic_beta_claude_tag_slack_channels" "all" {
  slack_workspace_id = "T0123ABCD"
}

output "channels" {
  value = data.anthropic_beta_claude_tag_slack_channels.all.items
}
```

Each entry in `items` has six attributes: `id`, `created_at`, `updated_at`, `settings`, `slack` and `sources`. The `slack` attribute holds Slack's own identifiers for the channel, `settings` holds its configuration, and `sources` gives the settings level each value comes from.